The repository skill scan in Claude Managed Agents runs once, at session start, over `.claude/skills` in a mounted GitHub repository. It reads the repository state checked out at that moment: the branch or commit given in the `github_repository` resource's `checkout`, or the default branch when none is given. Commits pushed while the session is running are not picked up. Getting updated skills takes a new session.